A market access consultant is mapping a disease where several decades-old generics are still prescribed as the baseline. She doesn't want a full write-up of each, but she doesn't want them ignored either.

The synthesis phase of asset-comps, a workflow in the anthropics/life-sciences GitHub repository, has a category for these: minor standard-of-care drugs. They are marketed Level 2 drugs, in the workflow's four competitor levels, that appear only as baseline standard of care, such as older generics, and that the subject asset (the drug being mapped) is unlikely to be compared with or to replace. Each gets one bullet of 1-2 sentences under "Other programs", in place of a paragraph and a category table row. The usual first treatment also keeps its row in the Main rivals table. When it is unclear whether a drug counts as minor, Claude is told to write the paragraph.